# Worked example: an M&A setup interview with no documents to share

Consider a hypothetical in-house lawyer running the M&A module of cold-start-interview, the setup skill for the corporate-legal plugin in Anthropic's claude-for-legal repository.

Claude opens with deal posture, and the lawyer answers that the company works both buy-side and sell-side. That answer sets the house default only. The skill notes that most companies have experienced both over time, so the side for any live deal is captured separately by the `--new-deal` flag. Asked whether the company is a serial acquirer with a standard playbook, the lawyer says each deal is designed from scratch, and that a mix of corp dev, legal and outside counsel runs it.

The lawyer has no request list or prior issues memo, so Claude asks directly about materiality for contract review. The suggested options are all contracts, those above a dollar amount, or the top N by revenue, and the lawyer picks the last. This threshold feeds /diligence-issue-extraction and /material-contract-schedule and determines which contracts are fully reviewed and which are triaged.

Because the lawyer does some sell-side work, Claude adds three questions: who decides what enters the data room, whether a disclosure memo or issues log is prepared, and who on the business side helps populate the room. The skill treats sell-side work as anticipating buyer findings and managing outward information flow, not reviewing inbound documents, which shapes diligence-issue-extraction's behavior under sell-side context.

Next come the closing checklist's location (the lawyer uses Excel; Smartsheet or a deal management tool are other examples), its owner, the cadence and channel of deal team briefings, and what the business reads versus what is for the file.

Since nothing was uploaded, Claude finishes by offering to draft an editable, reusable starter request list and issues-memo skeleton based on the stated materiality and category structure.